**Q: I pinned our plugin marketplace to a commit and added `syncRef` for our `stable` branch. Devices should now follow that branch automatically, right?**

No, `syncRef` doesn't change which version devices get. In Claude Desktop on 3P, a git marketplace is pinned when `ref` holds a full commit SHA, and devices get that commit. For such a pinned source, `syncRef` names the branch or tag in which the in-app configuration window looks for a newer commit. The window does this in Claude Desktop 20.24353.0 or later.

```json
{
  "source": "github",
  "repo": "acme-corp/claude-plugins",
  "ref": "a1b2c3d4e5f6a7b8c9d0e1f2a3b4c5d6e7f8a9b0",
  "syncRef": "stable"
}
```

To have devices follow `stable`, put the branch name in `ref`. That removes the pin, and a marketplace that needs a pin to install automatically then behaves as `"available"`.